**File renames in an `ant apply` project**

A file rename is not a resource rename for `ant apply`, the command in `ant` CLI 1.30.0 or later that manages Claude API resources from files. The new name counts as the declaration of a separate, new resource. Meanwhile the resource created from the old name stays on the API. It goes away only on a run that includes `--prune`, which archives it, or deletes it if it is a skill.